**Decision guide: choices when federating Okta to the Claude API**

Workload Identity Federation (WIF) lets an Okta service application, using the OAuth 2.0 `client_credentials` grant, obtain a signed JWT from Okta and swap it with Anthropic for a short-lived access token. Three decisions shape the setup.

**Key pair or client secret?** Choose **Public key / Private key** (`private_key_jwt`) when you want no shared secret in storage. Okta needs the workload's public JWK registered on the app. Use a client secret only where the environment can store it securely.

**Client ID or custom claim?** A federation rule is the Anthropic resource that states which tokens match. When one app is the identity you care about, match on `sub`. Okta fills that claim with the service app's Client ID (and fills `iss` with the authorization server's issuer URL), so the Client ID goes into `match.subject_prefix`:

```json
"match": {
  "subject_prefix": "0oa1b2c3d4e5f6g7h8i9",
  "audience": "https://api.anthropic.com"
}
```

To match on something else, first add a claim to the access token in the authorization server's **Claims** tab in Okta. The rule can then match it through the `claims` map or a Common Expression Language (CEL) `condition`.

**Wizard or Admin API?** The Claude Console offers a guided route: on the Workload identity page (`platform.claude.com/keys/workload-identity`), click **Connect workload** and select **Custom OIDC**. It walks through registering the issuer, creating a service account and creating the rule. The Admin API accepts the same values if you prefer to send them directly.